`metrics_md` is an optional string at the top level of the hillclimb v2 `state.json` in Claude Platform's eval report tooling. It carries a free-text rubric written in markdown. A second optional field, `perf_fields`, is an array of `PerfField` objects naming the runtime fields the report should surface. If `perf_fields` is missing, the renderer falls back to `cost_usd`, `in_tokens`, `out_tokens`, `web_searches`, `tool_calls` and `latency_s`.

```ts
perf_fields?: PerfField[],  // { id: string, label?: string, unit?: string }
metrics_md?: string,
```